`GET /v1/compliance/activities` serves the Compliance API Activity Feed. A Compliance Access Key or an Admin API key can call it with the `read:compliance_activities` scope. Querying or deleting the chats, files, and projects behind the returned activities is a separate task that requires a Compliance Access Key.

```bash
curl --fail-with-body -sS \
  "https://api.anthropic.com/v1/compliance/activities?limit=1" \
  -H "x-api-key: $ANTHROPIC_COMPLIANCE_ACCESS_KEY" \
  -H "anthropic-version: 2026-10-21"
```

On Claude Models on Google Cloud (Anthropic managed) and Claude Platform on AWS, use the platform's base URL and credentials instead of a key.